**Forum thread: first half of the `v1beta1` move, stuck twice**

**Question.** I run self-hosted Claude Managed Agents on GKE and am moving sandboxes from Agent Sandbox `v1alpha1` to `v1beta1`. My cluster was on an early 1.36 patch, below 1.36.3-gke.1767000, so I upgraded it. Two minutes later, this check returned a `conversion webhook` error. Did the upgrade break something?

```bash
kubectl -n cma get sandboxes.v1beta1.agents.x-k8s.io,sandboxclaims.v1beta1.extensions.agents.x-k8s.io,sandboxtemplates.v1beta1.extensions.agents.x-k8s.io,sandboxwarmpools.v1beta1.extensions.agents.x-k8s.io
```

**Answer.** Confirm that you landed on 1.36.3-gke.1767000 or a later 1.36 version, so that GKE serves both APIs. That error in the first few minutes just calls for a retry. Move on the moment the command comes back clean. Your next task is `cma-values.yaml`, the sandbox values file, in every environment: take out `gke.sandboxAPIVersion` if you ever set it, and make sure that `image.tag` or `image.references`, where used, corresponds to your server's release.

**Follow-up.** The check passes and the values are edited. From the top directory of the server's release archive, I deleted the warm pools and ran the chart upgrade, but Helm reported a conflict on `.spec.replicas` and nothing else.

**Answer.** For that conflict alone, repeat the full step with `--force-conflicts` added:

```bash
kubectl -n cma delete sandboxwarmpools --all
helm upgrade cma kubernetes/chart --namespace cma -f cma-values.yaml --wait --force-conflicts
kubectl -n cma rollout restart deployment
```

The last line restarts the dispatcher and any egress gateway. Adjust the namespace, Helm release, values files and `--set` options to match the environment. The flag is the remedy only when that conflict is the sole failure, and the move must not continue until the upgrade has succeeded.